Librarians edit a common acquisitions policy, and their ordering assistant on the Claude API should begin fetching it through a tool in threads that are already underway. No file-reading tool was declared when those threads began.

Adding a tool to `tools` counts as an edit for the preserved-thinking check, which asks whether the conversation before each replayed `thinking` block is unchanged. The way around this is to append the file-reading tool with `defer_loading: true` and announce it with a `tool_addition` block, under this beta:

```
anthropic-beta: mid-conversation-tool-changes-2026-07-01
```

It works only if `tools` already holds a non-deferred tool, such as the assistant's catalog search. In a thread without one, the developer moves the policy's text, deletes all earlier `thinking` and `redacted_thinking` blocks once, between tool rounds, as a recorded strip, and adds a regular file-reading tool in that same request.